**Q: I want a smoke test: send one prompt to Claude from TypeScript and see the answer in my terminal. What's the minimum?**

With a client from the Claude API TypeScript SDK already created, the job has two steps. First, await `client.messages.create` with a `model`, a `max_tokens` value and a `messages` array holding one user turn. Second, walk through `response.content`, which is a list of content blocks, and log `block.text` only for blocks whose `type` is `"text"`.

```typescript
const response = await client.messages.create({
  model: "claude-opus-5-6",
  max_tokens: 16000,
  messages: [{ role: "user", content: "What is the capital of France?" }],
});

for (const block of response.content) {
  if (block.type === "text") {
    console.log(block.text);
  }
}
```

Keep the `if`: without that check, TypeScript reports an error on `.text`.